To print all of a Slack workspace's channels from the Claude Tag API (beta, for Claude Enterprise organizations only), a plain loop in the Python SDK is enough. Here `T01ABCD2EFG` is Slack's own ID for the workspace:

```python
client = anthropic.Anthropic()

for channel in client.beta.organization.claude_tag.slack_channels.list(
    slack_workspace_id="T01ABCD2EFG"
):
    print(f"{channel.id}: {channel.slack.channel_id}")
```

The loop can yield more channels than `limit`, which only sizes each page. cURL callers and anyone running the `ant` CLI with `--format raw` must fetch pages one by one. The CLI otherwise follows pages automatically, and in the SDK that work is done by the auto-paginating iterator.